**I'd rather construct the Guzzle instance myself than rely on auto-discovery for Claude streams. What does that look like in the Anthropic PHP SDK?**

Create the Guzzle client with `'stream' => true`, then pass it in the `streamingTransporter` request option when you build the Anthropic client. Importing Guzzle's class under an alias avoids a name clash, because both libraries call their class `Client`.

```php
use Anthropic\RequestOptions;
use GuzzleHttp\Client as GuzzleClient;

$myStreamingClient = new GuzzleClient(['stream' => true]);
$client = new Client(
    requestOptions: RequestOptions::with(streamingTransporter: $myStreamingClient),
);
```

The option isn't limited to Guzzle. It takes a streaming-capable PSR-18 client, that is, one that implements the PHP standard for HTTP clients and returns the response body incrementally. A client that buffers would deliver all events at once at the end.